A line lead knows parts by the number printed on her manufacturing execution system (MES) screen and fears that cleaned-up keys will make them unsearchable. The data quality report from the `data-consolidate` skill in Claude for Manufacturing demonstrates that the `_verbatim` columns, which keep original values, answer a search by the spelling a source prints. It shows one lookup each for a format-drift, a revision-suffix and a case-and-whitespace spelling, each finding its source row. Plant staff search by the number their MES prints, and the examples show them that they can.

When only one system was read, no second spelling exists. The report then says "not applicable: single-source run" for the lookups and for mismatch classes 2 to 5, rather than inventing an example.